**Q: First time hiring here! My draft says we want a "sales rockstar" with a bachelor's degree. Does Anthropic's job post skill have anything to say about wording like that?**

It does. The job-post-builder skill in Anthropic's Small Business plugin includes a Job Post Structure Guide with an inclusive language checklist, and "rockstar" is on it. The checklist says to avoid "rockstar", "ninja", "guru" and "hustle culture" signals. It also says to avoid unnecessary degree requirements if experience is a valid substitute, so consider whether sales experience could stand in for that bachelor's degree. The remaining two items are to avoid gendered language and to aim for a grade level of 10–12 on the Flesch-Kincaid readability measure.